**Two self-hosted Managed Agents servers got the same config change. Risk detection on the new one says "Last check couldn't start", while the older one says Failed. Different problems?**

They can be the same problem. When a server's setup stops a risk detection check, the label depends on history. The page says "Last check couldn't start", unless an earlier check completed, in which case it shows **Failed** instead. That fits an older server with past completed checks.

Read the tooltip on the **Failed** label: it can say that the server's setup stopped the check. If so, the server log has the reason, as it does for "Last check couldn't start". One example of a setup that stops checks on self-hosted Claude Managed Agents is `inference.provider` set to `gateway`.